**Valid arguments or a JSON reply: two needs, two features**

One service passes Claude's arguments straight into a `get_order_info` function and needs them to fit its schema. Another stores Claude's answer as JSON and needs the same shape every time. On Claude Mythos 5.2, which returns a 400 error for forced tool calls, neither can get there by forcing. The first service needs strict tool use (`strict: true` on the tool definition), and the second needs structured outputs. Both send their Messages API requests with `tool_choice` set to `auto`.